A backend developer keeps her SSH keys in 1Password, so the identity file configured for her build server is the public half of the key. Her remote sessions in the Code tab of Claude Desktop fail to connect. A second server asks for a one-time code, and she wants to be able to supply it after a dropped connection.

Claude Desktop v1.37937.0, released on 2026-08-25, addressed both cases among its SSH session reliability improvements for Code. It fixed connections that failed when the configured identity file is a public key, an arrangement common with 1Password setups. It also let a reconnect ask for a password or a one-time code when one is needed. She should update to v1.37937.0 or later, leave the identity file as it is, and enter the code when the reconnect prompts her.